**Q: We're already a Cato Networks shop. Does Cato do anything with Claude, or do we need a different vendor for that?**

Cato Networks has its own integration. Its Cato AI Security product connects to the Claude Compliance API, the interface that security and compliance platforms build on to monitor Claude activity. Through that connection it secures, governs, and audits all Claude interactions. Specifically, it enforces real-time policies, prevents data leakage, and maintains comprehensive compliance visibility. The Compliance API is available to Claude Enterprise plans and Claude Platform customers, though it doesn't expose prompts or model responses for Claude Platform. On Claude Enterprise, ask the Primary Owner to enable the API, create an access key, and then follow the Cato Networks setup guide.